Each time a person at Anthropic views data belonging to your Claude Platform organization, you get a record of it, provided that the access falls within what Access Transparency covers. The record shows up in the Activity Feed of the Compliance API, and the reason codes tell you why the access happened. The event type to look for in that feed is `anthropic_access`.